**Recurring tasks in Claude Cowork**

Recurring tasks are a feature of Claude Cowork, the product in which a user delegates complete, multi-step work to Claude. The user sets up a recurring task, and it then runs automatically on the schedule that the user prefers. While such a task runs on its schedule, the user is free to focus on other priorities.